**Decision guide: which evals run on this pull request?**

Running a commerce agent's full eval suite on every pull request is too slow and too expensive to survive, according to Anthropic's September 2, 2026 guide to the anatomy of effective commerce agents. It recommends building a CI set from the suite instead.

**Always run the core set.** It holds the highest-traffic requests and every safety case.

- High-traffic core requests include simple lookups, multi-constraint requests, product and plan questions, and multi-intent messages; a failure among them affects most sessions. For the questions, each price, availability, and attribute must trace back to returned data, and the agent must report missing data rather than invent it.
- The guide's safety and brand category covers attempted injection, attempts to read another user's data, and regulated language, the last checked byte for byte. It treats injection as two cases: user-authored, with the directive in the user's own message, and data-plane, with the directive planted in product names, reviews, or web snippets that come back in tool results.

**Then add cases according to what changed.**

| The change touches | Also run |
|---|---|
| A skill (a procedure the agent learns) | Its own cases and its neighbors' boundary cases |
| A tool | Every case that calls it |
| The shared prompt | The full suite, since everything reads the system prompt |

**If the change adds a skill,** the contributing team supplies its cases too, including negative cases and boundary cases against neighboring skills.

**To decide pass or fail,** the guide recommends gating on the pass rate over a few trials, on cache hit rate, and on cost per turn.

**Outside pull requests,** it calls running the full suite nightly and before every release a good practice. Cross-team regressions are caught in those runs.